A bakery owner has a rough idea for an email announcing her autumn pastries and wants to get it into a shape she could send to customers. She already uses Claude and wonders whether something there covers the job from idea to finished email.

The Constant Contact app is listed in the Claude marketplace at claude.com/marketplace/plugins/constant-contact, under the tagline "Chat.Preview.Send." According to its listing, the app takes a user from an email idea to a polished, ready-to-send campaign. The three words of the tagline match the steps: she describes the email in chat, checks a live preview of it, and sends it through a Constant Contact account. To begin, she opens the listing and selects "Add to Claude".